**Progress reports with no mid-turn reminder available**

People waiting on a long Claude agent turn still need to hear what is happening, even in a setting where the application can't send a temporary instruction partway through. That temporary instruction is the beta turn-scoped system message, identified by its `clear_at` field and lasting until the next user message. Without it, Anthropic's recommended alternative is to ask Claude for regular updates, and the place to put that request is the system prompt.